"Remove the connectors" is step one of removing an MCP tunnel in Claude Enterprise. An Owner goes to **Organization settings > Connectors** in claude.ai and removes each custom connector that points at the tunnel domain. The step has to be finished before the next one, stopping the tunnel stack, begins.